Dana, a backend engineer, starts a long refactor on her desktop and wants to follow it from another device. She wonders whether that moves her work onto someone else's servers.

With Claude Code's Remote Control, it does not move the execution. A Remote Control session follows the same data flow as local Claude Code, because every part of the execution happens on Dana's own machine.

One thing does differ from an ordinary local session. For as long as Remote Control is connected, Anthropic's servers also hold a copy of the session transcript. That stored transcript is what keeps the conversation in sync across her devices. Dana should therefore expect two things together: the work runs on her desktop, and the conversation is stored by Anthropic as well while the connection is active.